**Is the default the safe choice for a trip researcher?**

"We leave it alone because the default must be more accurate," says the lead of a birdwatching tour planner that runs on Claude Fable 5. The agent browses for reserves, seasons and lodges, and nobody has tried a lower setting.

The setting in question is effort, a lever on Claude Platform that trades cost for intelligence. Anthropic tested Claude Fable 5 on four benchmarks: WideSearch, DeepWideSearch, BrowseComp and GDPval. On none of the four did the default effort buy anything measurable over `medium`, which matched its accuracy at about 70% to 87% of the cost.

That result supports a trial of `medium` for the planner. It covers Claude Fable 5 on those four benchmarks only, and models might have seen public benchmark tasks in training. The team should run its own itineraries at both settings before switching.